**Representing an LLM message in MCP sampling**

A message that goes to an LLM API, or comes back from one, needs a shape in Model Context Protocol (MCP) sampling. That shape always states who is speaking through a `role` of type `Role`, and always carries `content`. Metadata of type `MetaObject` may be attached under `_meta`, but it can be omitted. The schema names this structure `SamplingMessage`. Protocol version 2026-07-28 marks it deprecated under SEP-2577, and it is kept in the specification for twelve months or longer.